**What's `vault_credential.refresh_failed` for? I saw it in the Console's webhook event list and wondered whether it's worth subscribing to.**

It is the Claude Managed Agents webhook that fires when an MCP OAuth vault credential fails to refresh. Subscribe if you keep OAuth credentials for MCP servers in a vault and want to hear about refresh failures without polling. Do it ahead of time, because an event emitted while nothing was subscribed is never delivered.

The payload identifies the credential through `data.vault_credential_id`. A Flask handler using the Python SDK passes the raw request body for verification:

```python
event = client.beta.webhooks.unwrap(
    request.get_data(as_text=True),
    headers=dict(request.headers),
)
if event.data.type == "vault_credential.refresh_failed":
    alert_oncall(event.data.vault_credential_id)  # your own function
```

`unwrap()` reads the `whsec_` signing secret from `ANTHROPIC_WEBHOOK_SIGNING_KEY`.